A product manager at a logistics dashboard company wants to announce that enterprise customers can pay for Claude usage from their own Claude organizations. Before fixing a launch date, she asks the lead developer how settled the underlying interface is.

Linked billing, the Claude API feature that bills requests to a customer's organization once the customer approves an OAuth app, rests on Claude Platform OAuth, which is a Beta Service. That means prerelease software, provided under the company's agreement with Anthropic, such as the Commercial Terms of Service, together with the Service Specific Terms. During the beta, endpoints, parameters and behavior can change, and the service might not be suitable for production use. The developer's honest answer is that the integration may need updating while the beta runs, and that the team should read those terms and weigh the prerelease status before committing to a date.